An engineer on a restaurant-booking chatbot can call Claude from code through AWS but cannot open the Claude Console in a browser. Their role holds `AnthropicInferenceAccess`, a managed policy whose grants do not include console entry. On Claude Platform on AWS, a principal needs the IAM action `AssumeConsole` to open the Claude Console.

Three routes provide it. `AnthropicFullAccess` allows it because that policy grants `aws-external-anthropic:*`. `AnthropicLimitedAccess` allows it only under a condition, which is described in the AWS Managed Policy Reference entry for that policy. A custom policy can also grant `aws-external-anthropic:AssumeConsole` directly, which suits an engineer who needs the console without full access. `AssumeConsole` does not bind to a workspace ARN, so a statement scoped to one workspace will not grant it.